**Prefix check risk when async results are rewritten**

The prefix check can fail after async calls are turned into ordinary calls, if responses in the Claude Messages API conversation contain thinking blocks. The conversion edits `messages` by replacing first results and removing late results. Those same edits invalidate the prompt cache, beginning at the first message that was edited and continuing through everything after it. Should the fix also remove the wait tool, the invalidation runs from the start.